A linguist who documents a little-written language asks a colleague why anyone would give a typeface away for others to change. Her colleague points to the preamble of the SIL Open Font License 1.1, which Anthropic reproduces in the THIRD_PARTY_NOTICES.md file of its anthropics/skills repository for the fonts listed there. The preamble names three goals. The first is to stimulate worldwide development of collaborative font projects. The second is "to support the font creation efforts of academic and linguistic communities", which describes her own field. The third is to provide a free and open framework in which fonts may be shared and improved in partnership with others. The preamble goes on to say that licensed fonts can be used, studied, modified and redistributed freely as long as they are not sold by themselves.